Aisha builds internal dashboards for a sales team and wants a button that asks the company's research agent a question. The agent already runs in a container on port 8000, but she doesn't know what request it expects.

If it is the hybrid server from the Claude Cookbook's "Hosting your agent" notebook, which hosts a Python Claude Agent SDK research agent, she POSTs JSON with a `prompt` field to a session path. A session is one conversation, and the caller picks its name, here `demo-1`:

```bash
curl -N -s -X POST http://localhost:8000/sessions/demo-1/messages \
-H 'Content-Type: application/json' \
-d '{"prompt":"What are the three most interesting AI agent trends right now?"}'
```

The reply is a `text/event-stream` of SDK messages. One warning applies before she shares the address: the server has no auth. It validates the format of the session ID and otherwise trusts the caller, because authentication is the gateway's job.